A JSON body with `type` set to `"user_profile"`, `access_type` set to `"application"`, `enforcement_status` set to `"unrestricted"` and an empty `enforcement_actions` array describes a Claude API user profile, which records an entity that a platform serves. Beside those four, the same example body carries `id`, `created_at`, `external_user_details`, `metadata`, `name`, `programs` and `updated_at` at the top level. It is the example 200 response of the Claude API's Get User Profile endpoint.